A QA engineer named Tomás has a spreadsheet that marks each agent test as pass or fail. When a row fails, he cannot tell what the agent did or whether a tool confused it.

The report from the Claude Cookbook "Tool evaluation" notebook (Python, `claude-sonnet-4-6`) gives him that detail for every task. Each entry lists the Prompt, the Ground Truth Response (the expected answer), the Actual Response, Correct as ✅ or ❌, and the Duration. Tool Calls follows as a JSON object holding each tool's `count` and a list of per-call `durations`. This shortened excerpt shows the shape, with only the first of six durations kept:

```json
{
  "calculator": {
    "count": 6,
    "durations": [
      9.560585021972656e-05
    ]
  }
}
```

Two prose fields close the entry. Summary is the agent's account of its steps, and Feedback is its critique of the tools. Tomás reads those to explain a failing row.